`No project found with provided id, or it has already been deleted.` is the 404 text that `DELETE /v1/compliance/apps/projects/{project_id}` returns in the Claude Compliance API. The project detail, attachments, and collaborators endpoints use `No project is found with the provided id.` for the same situation. Normally the project ID does not exist or has been deleted. Since the API doesn't return every project in the new projects experience, either text can also appear for a project that still exists.